A research tool built on Claude Opus 4.8 might pair web search with a JSON schema for its answers, and its developer may look for Claude API guidance on how citations fit in. Claude Opus 4.8 has a version number below 5.5, so guidance reserved for models later than Claude 5.5 doesn't describe it, and Claude Mythos Preview is excluded in the same way. The note on citations with web search in Structured outputs is one such later-model item.